**Q: I inherited a connector scoped with the custom-connector skill from Claude for Manufacturing. Where would I find out why that access method was chosen?**

Look for the tier decision record. The skill works down a seven-tier access ladder, and this record states which rung was picked, why, what was ruled out, and what the customer gives up by not being one rung higher. It lives in the connection plan, `connector-output/connection-plan.html`, which lists each rung and the call that checked it. The chat reply is organised differently: the skill has Claude lead with the recommendation, the status, three questions and a manual/export/API comparison, and name the file.